**When Go gained web search, files, code execution and MCP**

Web search reached Go developers first, on 2025-05-18, in the 0.2.0-beta.4 build of `anthropic-sdk-go`. Four days later the Anthropic Go SDK added the Files API, the code execution tool, the MCP connector and the Claude 4 models. That 2025-05-22 batch was recorded under two release numbers issued the same day, 1.1.0 and 1.2.0.